A newly qualified teacher is kneeling beside one pupil while three others sit idle with their hands up, and the noise is rising. Adam Webster, architect of the Claude-powered K-12 assistant RileyBot, describes how teachers handle this with the tool. The teacher says, "I'm going to speak to this student, you three get started with RileyBot and I'll come back." On returning, the teacher hears, "we're okay; we sorted it ourselves." Webster's point is about how the students feel: "Even though RileyBot helped them, they feel amazing because they were in control of solving the problem." For the new teacher, the method is to name who she is helping, send the waiting pupils to RileyBot, and promise to check back.